A technology reporter is writing about when AI coding became reliable enough for companies to build whole products on it. She is looking for a company that named a specific turning point.

Figma's team did so in Anthropic's case study on the company. The team identified Claude Sonnet as its breakthrough moment, the point when code generation became good enough to enable its vision for Figma Make. Figma Make is the product in which a typed description or a design copied from Figma Design becomes an interactive prototype or app, so it depends on the model writing working code. The case study's list of key results also says Claude Sonnet consistently delivered on code quality, design intent and speed. For her article, the reporter can attribute the "breakthrough" label to the Figma team.